**What shape am I deserializing when Claude calls a tool?** *Defining a struct for Claude Messages API responses and I'd like the field list.*

A tool call is one block in the response's `content` array, with four fields: `type`, which is `"tool_use"`; `id`, which identifies the call; `name`, the tool being called; and `input`, the arguments.

```json
{
  "type": "tool_use",
  "id": "toolu_01T1x1fJ34qAmk2tNTrN7Up6",
  "name": "get_weather",
  "input": { "city": "San Francisco" }
}
```

In this example from `claude-opus-5-6`, the `get_weather` tool declared a required string property called `city`, and `input` supplies it as `"San Francisco"`. Other block types can share the array: a `thinking` block came first in that response.